Progress and Plans are the first two sections of a 3P update (Progress, Plans, Problems) in the format set by the internal-comms skill in anthropics/skills. Progress covers what the team accomplished, with the focus mainly on things shipped, milestones achieved and tasks created. Plans covers what the team intends to do over the next time period, concentrating on items that are top-of-mind and high priority for the team.